A hotel chain prototyped its concierge agent in Python and now hands it to two backend teams, one writing Go and one writing Java. Both need to carry over the settings that decide which tool calls require approval.

Those settings are permission policies in Claude Managed Agents (beta), and the field names change with the SDK language:

| Python | Java, PHP | C# | Go |
| --- | --- | --- | --- |
| `default_config.permission_policy` | `defaultConfig.permissionPolicy` | `DefaultConfig.PermissionPolicy` | `DefaultConfig.PermissionPolicy` |
| `mcp_server_name` | `mcpServerName` | `McpServerName` | `MCPServerName` |
| `mcp_servers` | `mcpServers` | `McpServers` | `MCPServers` |
| `tools` | `tools` | `Tools` | `Tools` |
| `name` | `name` | `Name` | `Name` |

The Go team should watch the capitalization: Go writes `MCP` in full capitals, while C# writes `Mcp`. The Java team uses a lowercase first letter. In every language, the MCP toolset's server name must match the name of a declared MCP server.